**How the MCP Inspector destination guard handles redirects, DNS rebinding and proxies**

The destination guard in MCP Inspector v2 keeps OAuth requests away from link-local and cloud metadata addresses, and it applies beyond the first URL. Every redirect hop is checked again. When a hop leads to another origin, only content-negotiation headers are kept. The address that passed the check is the address the Inspector connects to, so a DNS-rebinding hostname cannot change between check and connection. One limit applies: behind `HTTPS_PROXY` the proxy resolves hostnames, so blocking metadata addresses is the proxy's job.